**Reading and changing the tags on a Claude project**

*Q: I expected a `tags.list` method for a Claude project's tags in the Anthropic TypeScript SDK. What should I be calling instead, and how do I modify them?*

A: Reading is done with `retrieve`, and modifying with `update`. Both are beta methods on `client.beta.organization.apps.projects.tags`, and both take the Claude project ID first:

```ts
const tags = await client.beta.organization.apps.projects.tags.retrieve(
  claudeProjectID,
  { ...params },
);
await client.beta.organization.apps.projects.tags.update(claudeProjectID, { ...params });
```

They use the path /v1/organizations/apps/projects/{claude_project_id}/tags, with GET for `retrieve` and POST for `update`. The return type is `BetaProjectTags` in both cases.